`us-docker.pkg.dev/anthropic-public-registry` holds the three signed artifacts of a Claude Enterprise MCP tunnel release: the Helm chart, the proxy image and the tunnel client image. Each is referenced by a digest that starts with `sha256:`.

```
us-docker.pkg.dev/anthropic-public-registry/charts/tunnel@<chart-digest>
us-docker.pkg.dev/anthropic-public-registry/images/tunnel-gateway@<gateway-digest>
us-docker.pkg.dev/anthropic-public-registry/images/tunnel-client@<client-digest>
```

Docker, Helm and Argo CD don't check the signatures on them. Verify all three with cosign 3 or later ahead of each install or upgrade, even when you deploy with Docker Compose.